A team running a podcast show-notes agent decides that it no longer needs a second model's guidance. A developer updates the agent and simply drops that setting from the request. New sessions still show consultations.

In Claude Managed Agents (beta), omission doesn't remove the advisor, the model that an agent consults mid-turn. When an agent already has the `multiagent_20261001` type, any setting missing from an update holds on to its stored value, and that includes `advisor`. Removal has to be explicit, through an agent update like this one:

```json
{
  "multiagent": {
    "type": "multiagent_20261001",
    "advisor": {"type": "disabled"}
  }
}
```

The same rule keeps the request short. The `subagents` setting, which covers delegation, and the `workflows` setting, which covers programs that run many agents in the background, stay as stored, so the developer doesn't resend them. An update that changes `multiagent.type` from `coordinator` behaves differently and replaces the whole block.